**Q: I'm a student in our housing clinic and our professor is swamped. Can I run the setup for the legal-clinic plugin on her behalf?**

You can't. Setup in Anthropic's `legal-clinic` plugin (anthropics/claude-for-legal on GitHub) is handled by the `cold-start-interview` skill, and only the clinic's supervising attorney may run it. That person must be licensed and supervising students under the jurisdiction's student practice rule for the setup to be valid. When the user identifies as a student, staff member or administrator, the skill tells Claude to stop the interview and not proceed. Ask your professor, if she is the supervising attorney, to run:

```
/legal-clinic:cold-start-interview
```

Students have their own command for onboarding each semester:

```
/legal-clinic:ramp
```